**Decision guide: what Claude checks or asks before posting payroll**

Several choices in payroll bookkeeping depend on the business and its tools. The Books Sync reference of the payroll-prep skill, part of Anthropic's small-business plugin in the GitHub repository anthropics/knowledge-work-plugins, tells Claude how to settle each one.

**Can the ledger's connector write a journal entry?** If it has a journal-write path, post through it. If not, give the owner or bookkeeper a balanced entry to key in. This capability changes by release, so verify it before making a promise, and never name a single ledger as the expected home for the entry.

**Where do the final amounts come from?** Take them from the payroll provider where possible. When the owner ran payroll manually, get the owner's confirmation of final gross and tax amounts first, then post.

**Has the owner given a burden rate?** A burden rate is a loading applied to wages for job costing. If none was given, do not make one up. The skill warns that a made-up 22% loading makes every job margin wrong in the same invisible direction.

**Does the pay period straddle a month end?** The entry's period follows the pay date. A period ending March 31 and paid April 4 posts to April cash and, if the owner accrues, to March wages. Ask which treatment the owner uses instead of choosing one.

**Does the owner accrue wages at month end?** If so, the portion of the period worked in the prior month gets an accrual entry and a reversal. Ask this once and remember the answer. According to the skill, most small businesses do not accrue, and adding accruals to books that never had them makes the year harder to close.